**Finding out what the other side changed in a returned agreement**

A negotiator who receives a Word file full of the counterparty's tracked changes needs to know what moved and which revisions deserve resistance. Asking "Summarize what the other side changed and flag anything that's worth discussing" produces that overview, and a request to sort the revisions by severity also works. Redline summaries of this kind come from Claude for Word, the Claude add-in for Microsoft Word available on Pro, Max, Team, and Enterprise plans.